**Q: Reviewing a Go PR that streams Claude tool calls. The author checks `err` only on the outer range. Is that enough?**

It isn't, because both loops return an error to check. The Go SDK's beta tool runner, which runs your tools for Claude, streams through a runner built with `client.Beta.Messages.NewToolRunnerStreaming(tools, anthropic.BetaToolRunnerParams{...})`. You iterate it with `runner.AllStreaming(ctx)`. Each outer iteration yields a stream of events for one API call along with an error, and ranging over those events yields a second error.

```go
for events, err := range runner.AllStreaming(ctx) {
	if err != nil {
		log.Fatal(err)
	}
	for event, err := range events {
		if err != nil {
			log.Fatal(err)
		}
		fmt.Println(event)
	}
}
```

Ask the author to add the inner check before handling `event`.